**Adding a slash command to a plugin without registering it**

A plugin author who wants Claude Code to offer a new slash command has no registration step to perform. Placing a Markdown file in the plugin's `commands/` folder, a sibling of the `plugin.json` manifest file, is enough, because Claude Code picks such files up at plugin load time. The command-development skill of the plugin-dev plugin, in Anthropic's claude-plugins-official repository on GitHub, calls this behavior auto-discovery in its reference on plugin-specific command features.

```
plugin-name/
├── commands/
│   └── foo.md
└── plugin.json
```